**Purpose of the preserved-thinking probe's self-test**

Running `drop_block_probe.py` with `--self-test` stages one conversation that is broken on purpose and checks that the Claude API reports the edit. The Python probe targets preserved thinking, in which models such as Claude Fable 5.2 and Claude Opus 5.5 sign each `thinking` block against the system prompt, tools and messages that preceded it. The self-test belongs before any count of prefix breaks (conversations whose earlier content changed). If a known edit goes unreported, the later counts can mean nothing. Use a test key and keep it away from production traffic.